**Cache token counts for Claude Code: exposed anywhere in the analytics report?**

Yes, per model. A Claude Code Analytics API record includes a `model_breakdown` array with an entry for each Claude model used. An entry names the model in `model`, reports usage in `tokens`, and prices it in `estimated_cost`. Inside `tokens`, `cache_read` and `cache_creation` give cache-related usage alongside `input` and `output`:

```json
{
  "model": "claude-opus-5-6",
  "tokens": {
    "input": 100000,
    "output": 35000,
    "cache_read": 10000,
    "cache_creation": 5000
  },
  "estimated_cost": { "currency": "USD", "amount": 113 }
}
```

For a record's overall cache reads, loop over the array and add the `cache_read` values. The cost `amount` is in US cents.